**Q: I appended the `tool_result` message to my conversation history, but my customer still has no answer from Claude. What's missing?**

A second API call. Appending the `tool_result` (the user message carrying your client-side tool's output) only changes your local list. Anthropic's Python support chatbot example then sends the updated history back to the Claude API:

```python
follow_up_response = self.generate_message(
    messages=self.session_state.messages,
    max_tokens=2048,
)
```

`generate_message` is the example's wrapper around `messages.create`, and both calls go through it. The follow-up therefore uses the same model (`claude-opus-5-6`), the same system prompt and the same tools as the first request.

From the follow-up response, the chatbot takes the text of the first `text` block as `response_text`, appends `{"role": "assistant", "content": response_text}` to the history, and returns that string for display to the customer.